The `parsedOutput()` method is where the Claude PHP SDK tells you whether a structured outputs reply (JSON that Claude produced to follow your schema) could be turned into your class. On success it hands back an instance of that class. When parsing fails, the return value is `null` or an error array instead, so narrow the type with `instanceof` before you touch a field.

```php
// ContactInfo is the class sent as outputConfig: ['format' => ContactInfo::class]
$contact = $message->parsedOutput();
if ($contact instanceof ContactInfo) {
    echo $contact->email;
}
```